Keeping a recording indicator in step with the real state of a Zoom Video SDK for Web session calls for a listener on the SDK client. In the Zoom plugin's cloud recording guide, the state 'Recording' shows a recording indicator, 'Paused' shows a paused indicator, and 'Stopped' hides the indicator. The state arrives as `payload.state`:

```javascript
client.on('recording-change', (payload) => {
  const { state } = payload;
});
```

The event being listened to here is named `recording-change`.